An expired environment secret stops a Claude Code self-hosted orchestrator: Anthropic rejects its polls, and it exits. The way to avoid this is to write a fresh secret into its `--environment-secret-file` ahead of the expiry. From Claude Code v2.1.346 onward, the orchestrator, which launches runners for queued cloud sessions, publishes that deadline in Unix time through the Prometheus metric `claude_code_self_hosted_orchestrator_environment_secret_expiration_timestamp_seconds`. This applies to self-hosted environments, a public beta feature for Team and Enterprise plans.